**Is it safe to join all the deltas from a Managed Agents thread stream and save the result as the official message?**

Save the final event instead. The streaming deltas on the beta Stream Session Thread Events endpoint of the Claude API (`GET /v1/sessions/{session_id}/threads/{thread_id}/stream`) are best-effort. These are the `event_start` and `event_delta` previews that a connection receives when the `event_deltas[]` query parameter is set. When the final event is produced, it carries the complete content, which makes it the version to store and to display in place of the preview text.

One exception matters: if the model request ends early from an error or interrupt, no final event comes, and the terminal `span.model_request_end` closes the preview.